**Q: Is `client_assertion` just where my Okta client secret goes when I request a token for Claude API federation?**

No, it isn't a secret string. In the keyless `private_key_jwt` setup for Workload Identity Federation (WIF), `client_assertion` carries an RFC 7523 JSON Web Token (JWT) that your workload builds and signs with the Okta app's private key; the matching public JWK is registered on the app in Okta. Send it alongside `client_assertion_type`, set to `urn:ietf:params:oauth:client-assertion-type:jwt-bearer`. In Python, the form data posted to Okta's `/v1/token` endpoint looks like this, where `build_signed_client_assertion()` represents your signing code:

```python
data={
    "grant_type": "client_credentials",
    "scope": "anthropic.access",
    "client_assertion_type": "urn:ietf:params:oauth:client-assertion-type:jwt-bearer",
    "client_assertion": build_signed_client_assertion(),
}
```